The volunteer secretary of a community choir, Helen, is trying out looks for the group's first website. The committee has not agreed on anything yet, so she worries that an experiment might appear online before they have seen it. She also wonders where the finished site would live.

According to WeInc's listing for the Copy Any Design plugin, "Nothing goes public without your yes." Helen can have a design rebuilt, look at the preview link that comes back in the chat, and hold off until the committee agrees. When she approves, Claude can use the plugin to publish the site to a free weinc.app address. Claude can also connect the user's own domain, meaning a web address the choir holds itself, although using one's own domain is part of a paid WeInc plan. The plugin's tools include `publish_website` and `connect_domain`.